Raising a proxy's body limit and request duration is only part of letting slow uploads reach a self-hosted Claude Managed Agents server. An operator who has done that still has two changes left: set the idle timeout to more than 10 minutes, and disable buffering. Both changes apply to the upload call of the Files API, a preview feature on self-hosted servers, and that call is `POST /v1/files`.